**Before and after: removing a hard-coded agent ID from a Bash script**

A small script printed the versions of a Claude Managed Agents agent with the `ant` CLI. Its first draft needed editing whenever someone wanted a different agent.

*Before*

```bash
ant beta:agents:versions list \
  --agent-id agent_011CYm1BLqPXpQRk5khsSXrs --format jsonl
```

*After*

```bash
FIRST_AGENT=$(ant beta:agents list --transform id --raw-output | head -1)

if [ -z "$FIRST_AGENT" ]; then
  echo "no agent ID captured" >&2
  exit 1
fi

ant beta:agents:versions list --agent-id "$FIRST_AGENT" --format jsonl
```

*What changed.* The ID now comes from the agent list. `--transform id` selects one field from each result, and `--raw-output` drops the quotes, so the variable holds only the identifier. One bare ID per line lets `head -1` keep the first result without any JSON parsing. `--raw-output` removes quotes in the same way from other transformed values, such as `--transform 'content.0.text'` or an error field picked with `--transform-error`.

*Why the empty check is there.* When the Claude API returns an error, `ant` exits with code 1 and sends its whole report to stderr: the method, URL and response status, followed by the response body. Command substitution captures stdout, so the error text does not land in `FIRST_AGENT`, and the script stops before it uses a blank ID.

*Covering every agent.* The same output feeds `xargs`:

```bash
ant beta:agents list --transform id --raw-output |
  xargs -I {} ant beta:agents:versions list --agent-id {} --format jsonl
```